Custom slash commands were introduced in Claude Code 0.2.31, released on April 2, 2025. With that version, Markdown files stored in `.claude/commands/` directories appeared as slash commands, which are commands typed with a leading forward slash. Using one of these custom commands inserted a prompt into the conversation with Claude.

```
.claude/commands/
```